Colnodo said it uses Claude to build a platform containing global information on Community-Centered Connectivity Initiatives and to improve the monitoring of its projects. In its testimonial on the Claude for Nonprofits page, the organization also said it takes on much more than it previously could, all while helping to bring internet access to rural communities in Colombia.